In the finance channel, Claude answers questions about Stripe without trouble. When Omar, a support lead, asks something similar in his own team's channel, Claude can't get to Stripe at all. He suspects the credential has gone bad.

When a Claude Tag connection works in one channel but not another, the likely cause is that the connector, or the bundle that holds it, doesn't apply to the failing channel. Omar's admin can check by opening the support channel's page from the **Channels** tab under **Claude's access** and looking for Stripe in that page's **Claude's access** table. The troubleshooting entry titled "A connection works in one channel but not another" covers this case.

One consequence deserves thought before the connector is extended to support: every member of a channel where it applies can use it through Claude and reach whatever the connected account can reach.